**Members of `settings` for a Claude Tag channel**

`settings` is the object that carries a Slack channel's Claude Tag configuration in the response of the Claude API's beta Get Slack Channel endpoint. The example response gives it six members: `enabled`, `environment_id`, `guest_policy`, `instructions`, `model` and `reply_mode`. Two of them, `guest_policy` and `reply_mode`, are objects with a `type` field.

```json
"settings": {
  "enabled": true,
  "environment_id": "environment_id",
  "guest_policy": {"type": "allow"},
  "instructions": "instructions",
  "model": "model",
  "reply_mode": {"type": "automatic"}
}
```